An engineer named Tomasz inherits a payment service on his first week at a new job. Customers reported slow checkouts yesterday, and he would rather ask about the service's records in plain sentences than hunt through unfamiliar screens.

His team keeps its monitoring data in Better Stack, so the Better Stack plugin for Claude suits the job. According to its marketplace listing, the plugin connects Claude to a user's Better Stack Uptime and Telemetry data. The listing names four kinds of work that the agent can then do, all in natural language: query logs and metrics, build dashboards, manage uptime monitors and respond to incidents.

For the checkout problem, Tomasz needs the first kind. He adds the plugin to Claude and phrases his question about logs and metrics as an ordinary request. Building a dashboard afterward works through natural language too.